**Compacting at 100,000 tokens rather than the default**

By default, automatic summarization on the Claude Messages API starts at 150,000 input tokens once threshold compaction (beta) is enabled. To have it start earlier, such as at 100,000, the request states its own threshold. In Python, call `client.beta.messages.create` with the `compact-2026-01-12` beta and add a `trigger` object to the edit:

```python
edit = {
    "type": "compact_20260112",
    "trigger": {"type": "input_tokens", "value": 100000},
}
response = client.beta.messages.create(
    betas=["compact-2026-01-12"],
    model="claude-opus-5-6",
    max_tokens=16000,
    messages=[{"role": "user", "content": "Help me build a website"}],
    context_management={"edits": [edit]},
)
```